With automatic caching, the Claude API picks the block to cache by a fixed rule: it caches the last cacheable block of the request. You opt in by setting `cache_control` at the top level of the request, and because that one field is all it takes, this is the simplest form of prompt caching. In the TypeScript SDK it looks like this:

```typescript
const response = await client.messages.create({
  model: "claude-opus-5-6",
  max_tokens: 16000,
  cache_control: { type: "ephemeral" }, // caches the last cacheable block
  system: largeDocumentText,
  messages: [{ role: "user", content: "Summarize the key points" }],
});
```